The sidebar of a travel-planning app shows each past trip conversation, with menu items to open, rename, put away or remove it. Its developer earlier found that saved agent configurations cannot be deleted and wonders whether conversations share that limit.

They do not. In Claude Managed Agents (beta, header `anthropic-beta: managed-agents-2026-04-01`), each conversation can be a session, and sessions support both deleting and archiving, whereas agents only archive:

```
GET    /v1/sessions                       ListSessions
POST   /v1/sessions                       CreateSession
GET    /v1/sessions/{session_id}          GetSession
POST   /v1/sessions/{session_id}          UpdateSession
DELETE /v1/sessions/{session_id}          DeleteSession
POST   /v1/sessions/{session_id}/archive  ArchiveSession
```

ListSessions is paginated, so a long sidebar loads page by page. Renaming goes through UpdateSession, which can change `title`. "Put away" maps to ArchiveSession and "remove" to DeleteSession.